**Q: We locked down our Claude Tag channel to a handful of domains, yet Claude still came back with web search results. Did the allowlist fail?**

The allowlist is working; it doesn't apply to web search. Domain entries, connectors, and the environment's network access setting control network requests, meaning traffic that Claude's isolated sandbox sends to a host, such as an API call, a `curl` fetch, or a package install.

Web search in Claude Tag happens on Anthropic's servers rather than in the sandbox, so none of those three settings governs it. For the same reason, you don't need to add a domain entry or a connector, or change the environment's network access, with web search in mind.